When retries, transport, coercion, or SSE and multipart handling misbehave in the `anthropic` Ruby gem, the preferred place for the repair is the code generator, since that code under `lib/anthropic/internal/**` is generated infrastructure. An unknown enum member, a nullability mismatch or a missing required field that leaves the models unable to represent a response goes to the OpenAPI spec, as does a missing parameter or a stale doc string. This upstream-first rule, applied wherever possible ahead of local patches, comes from the CLAUDE.md guide of anthropic-sdk-ruby.